Whoever handles a support ticket after triage needs to get up to speed fast and should not repeat work that someone else has finished. Internal notes serve both needs when they convey the context clearly and record which things were checked and which were ruled out. Writing notes this way is advised by the `/ticket-triage` skill, which is part of the customer-support plugin in Anthropic's anthropics/knowledge-work-plugins repository.